**Q: My manager thinks moving to newer Claude models will raise our per-token rates. What do I tell her?**

Show her the base prices per million tokens (input / output), because several newer models are cheaper than their predecessors:

- **Fable:** Claude Fable 5.2 is $8 / $40, while Claude Fable 5.1 and Fable 5 are $10 / $50.
- **Opus:** Claude Opus 5.6 and Opus 5.5 are $4 / $20, while Claude Opus 5, 4.8, 4.7, 4.6 and 4.5 are $5 / $25.
- **Sonnet:** Claude Sonnet 5.6, 5.5 and 5 are $2 / $10, while Claude Sonnet 4.6 is $3 / $15.

Older models might still be available, but Anthropic's guidance is to default to the latest models where possible. Migration guides cover how to make the move.